When two models largely saturate a benchmark subset and their scores match, the bill is what separates them. That happened in one of Anthropic's coding comparisons on Claude Platform: both models, each at default effort, scored the same within run-to-run noise, but one solved each task for about a fifth of the other's cost. The test was Anthropic's SWE-bench Pro subset, which is not comparable to the public leaderboard. Claude Fable 5.1 was the expensive model, and Claude Opus 5.5 was the cheaper one.